How big can one job get? The operator of a sports statistics service asks this after watching an agent start a helper for every match in a season. Her tasks never need more than a few dozen helpers.

Her server is self-hosted Claude Managed Agents, and the job is a workflow run: the background execution of a script that an agent wrote to start many agents, under the beta feature dynamic workflows. By default, one run can start 1,000 agents and can last about a day.

For smaller runs, she lowers `workflows.max_agents_per_run` in the server's settings file and then applies the change. That setting is the number of agents that each new run can start.